Audio, video, chat, share and webinar events are hooked up, where needed, after an iOS app built on the Zoom Meeting SDK has passed the join/start decision branch. The partner-built Zoom plugin for Claude places this work fourth in its iOS lifecycle workflow, immediately behind that branch, and calls the step "in-meeting event wiring."